Workers are not sent back to questions that were already answered before a run was interrupted. When the recorded phase is a wave, meaning the step where worker sub-agents tackle the round's queries, the session asks the bookkeeping script which query stems have answers and starts workers only for the rest. Because that launch counts as the first of the wave, the wave keeps its one re-run. The check is the `answers` command of ledger.py, used on resume by `/math-proof:siege` in the math-proof plugin for Claude Code.